**What members must do on their own computers**

Priscilla runs the help desk at an organization with HIPAA compliance enabled. The Owner has finished the admin settings, and she is writing the staff email about getting Claude to run analyses on their Macs and Windows PCs.

Her email needs two instructions for Claude Science. Members update the Claude desktop app to version 19.39161 or later, then turn on **Let Claude Science run code on this computer**, found in **Science** in the sidebar under **Your computer**.

A higher version applies if the organization limits SSH by role. Members then need 20.35637.0 or later once it's available, because earlier versions stopped applying the limit when the standalone Claude Science app closed. Until they update, the Owner can leave **SSH** off. The email should also say that protected health information (PHI) must be kept out of Claude Science.